"READ FOR TRIAGE, NOT OPINION" heads the triage template of the `/demand-received` skill in the litigation-legal plugin of Anthropic's claude-for-legal repository. The notice describes the document as an intake scan and options analysis, not a legal merit opinion, and says every merit call belongs to counsel. The triage rating (substantial / debatable / weak / frivolous) and the A/B/C/D response recommendation both carry `[SME VERIFY]` flags asking counsel to confirm. Each authority cited in the demand is flagged inline with `[SME VERIFY: applicability / currency / jurisdiction]`.